Nadia's connection dropped midway through a script that prepares forty Slack channels at her school district for Claude. She cannot tell which calls went through, and teachers had already begun using Claude in a few of the channels. She asks whether running the whole list again is safe.

With the beta Claude Tag API, the Set Up Slack Channel request can be repeated:

```
POST /v1/organizations/claude_tag/slack_channels
```

When a channel is already set up, the existing channel is returned. It makes no difference which of three routes set it up: in claude.ai, by Claude's first use in the channel, or by an earlier request. That covers the calls that succeeded before the drop as well as the channels the teachers reached first. Nadia reruns the full list without sorting it and collects each channel's identifier from the responses.